A team that wants Claude Tag to keep reading a Slack channel through long silences or heavy traffic, replying whenever it can help, needs a mode in which Claude won't stop reading on its own. That mode is `{"type": "always_awake"}`, which might not be available in every channel. The similar `{"type": "automatic"}` also reads and replies when useful, but lets Claude stop reading a quiet or busy channel. Each is a `reply_mode` value in the beta Claude Tag API for Claude Enterprise organizations.